**Q: Who speaks in Anthropic's Opus 4.6 webinar with Shortcut and Hex?**

Three people are featured in "Building Products on Claude Opus 4.6 — A Customer Success Story with Shortcut and Hex." Nico Christie represents Shortcut, where he is listed as Co-Founder and Chief Product Officer. Olivia Koshy, Product Lead at Hex, speaks for that company. Anthropic's side is covered by Carly Ryan from Applied AI. Christie and Koshy are the two product builders who describe their experience running Claude Opus 4.6 in production, and Ryan joins them as the Anthropic team member in this on-demand session.